Priya runs platform engineering at a logistics company. Her team already watches its services in an OpenTelemetry collector, and she wants spans from the organization's Claude workspaces to arrive there too, without writing her own forwarding script.

The Claude API has a beta organization endpoint for this, Create a Telemetry Destination. A call to `POST /v1/organizations/telemetry_destinations` registers an OpenTelemetry destination for the whole organization. Priya sends the collector's base URL and says which workspaces to cover:

```json
{
  "endpoint_url": "https://gateway.example.com",
  "workspaces": {"type": "all"}
}
```

The response is a `BetaTelemetryDestination` object. Its `type` is `"telemetry_destination"`, and its `id` is the destination's unique ID, which has the form `tdst_...`. Priya records that ID in her team's infrastructure notes so that everyone knows which destination feeds the collector.